Eight of the 18 tools on one Claude marketplace listing are named for neither accounts nor opportunities. Half of those eight refer to records, namely `top_records`, `preview_records`, `fetch_records`, and `find_record_by_crm_id`. The remaining half are `situation_search`, `get_scorecard`, `get_engaged_people`, and `backstory_home`. The listing is for Backstory, a plugin that gives Claude a link to a team's deal and account history.